Continuing a Claude conversation after sharing it doesn't reveal the new messages to people viewing the link. They see what existed when the chat was shared: the earlier messages and any artifacts among them. If the user does want the follow-up exchange to appear, the way to do that is to reopen the share dialog and press the button named "Update shared chat."